**Can a new Claude capability be used before it is standard?**

Yes, when it is offered as a beta. New model capabilities and experimental features on the Claude API can be tried ahead of their arrival in the standard API, and the access comes with conditions. Not every region is guaranteed to have the feature, and the pricing or rate limits may not match the usual ones. Breaking changes can happen with notice, and deprecation or removal is possible. A request opts in through a beta header, which is the `anthropic-beta` header carrying the feature's beta name.